Volunteers at a crowdfunding nonprofit rotate often, so its Rails app shows a small "who has access" card plus a button that downloads the whole list of people in its Anthropic organization. The card looks right. The download contains the same few rows as the card.

Both features read `.data`, and in the Ruby SDK `.data` holds one page. The list comes from the Admin API, Claude Platform's organization-management API, available under `client.beta.organization` in SDK releases from August 26, 2026 on. The method that continues through later pages is `.auto_paging_each`.

```ruby
# card: one page is enough
preview = client.beta.organization.users.list(limit: 10).data

# download: every member
rows = []
client.beta.organization.users.list(limit: 10).auto_paging_each { |user| rows << user }
```

The card can keep `.data` as a preview, while the download switches to `.auto_paging_each`.